**Scenario: a connector request from start to finish on a Claude Team plan**

Dana has joined a newly created Team organization and wants Claude to create Linear issues. In a chat she types "/" to open the menu (the "+" button in the lower left corner does the same), hovers over "Connectors," selects "Manage connectors" and clicks the "+" button next to Connectors to open the Connectors Directory.

In her organization, Slack, Gmail, Google Calendar and Google Drive are already enabled. Many new Team and Enterprise organizations start with these connectors, although HIPAA-ready and K-12 education organizations don't. Linear hasn't been enabled, and Dana can't add it herself, so she selects "Request" on its page.

Marco, an Owner, finds the request in Organization settings, on the Requests tab of Notifications. Had the organization had a Home page, the request would have appeared on that page's Requests tab instead. As an Owner or Primary Owner, he has three responses available:

- **Approve**, which adds the connector for the organization.
- **Decline** the request.
- **Decline and block** the connector, so that no one else can request it until an owner adds it.

He approves, and Dana then authenticates with Linear on her own account before using it.

Members usually can't request a connector that has already been added. Should a second Linear request reach Marco anyway, he would decline it, because approving it fails with "That connector is already installed." To view the organization's connectors or remove one later, he goes to Organization settings > Connectors.